No request reaches the Claude API without an API version applying to it. For code written in TypeScript or JavaScript with Anthropic's SDK, that version follows the library's major release: it is whichever API version was current when that major release came out. A team planning to adopt a newer API version should therefore plan a dependency upgrade, taking the Anthropic TypeScript SDK package, `@anthropic-ai/sdk`, to a new major version.